Each new Claude model release can shift two things: how far apart two models are in capability, and how their prices compare. Both decide whether it pays for an executor model to consult a stronger one, because the stronger model has nothing to hand over beyond what the executor is missing. For this reason, an advisor pairing on the Claude Platform needs a fresh test whenever a model is released.